**Choose a media source before the first send**

Content behind a URL can differ from its first fetch, which fails the Claude API's preserved thinking check that history before a `thinking` block is unchanged. Repairing this mid-conversation by rewriting the old block is not safe, since moving a block that was sent with a `url` source to another source counts as an edit too. For any image or document that later turns will refer to, start with a stable source on the very first request: a `file_id` or base64.